**Annotated session: trying one idea on a Claude API summarizer**

The developer below uses the claude-api skill's latency workflow. Notes in italics explain each turn. The figures are illustrative.

```
/claude-api latency-optimize try streaming in the summarizer
```

*An idea to try is a request for changes, like "make it faster" or "find what you can". It permits edits to the working tree with no further asking. The edit is left uncommitted, and changes are made one at a time or as separate patches so that each can be reverted alone.*

**Assistant:** The streaming edit is in place, uncommitted. Timing it and running your eval means billed calls. May I run them?

*Permission to edit does not include permission to spend. The edit is also still a proposal, since nothing has been measured.*

**Developer:** Up to $8.

*Every run within $8 is now approved. A run that would go past $8 needs a new yes.*

**Assistant:** I also want to measure a second setting that costs more per task. It sits behind a flag.

*Settings that are only being measured belong in a test runner or behind a flag.*

**Assistant:** Current setup: 9.0 s, eval 88%, $0.020 per task. Change that adds no cost: 7.8 s, 88%, $0.020. With the paid setting as well: 6.1 s, 88%, $0.031.

*Seconds, quality and cost appear together. Because the fastest result depends on paying more, the report shows beside it what the no-added-cost change delivers alone.*

**Assistant:** Shall I commit the streaming edit?

*Committing, like switching branches, happens only after asking.*